# The Callbacks of the `@zoom/rtms` Client

The official `@zoom/rtms` SDK hands Zoom RTMS media to an application through callbacks registered on a client created with `new rtms.Client()`. The callbacks below appear in the SDK Quickstart of the RTMS skill, part of the partner-built Zoom plugin in the anthropics/knowledge-work-plugins repository on GitHub, which describes this SDK as the fastest way to receive RTMS media. They fall into three groups.

## Text callbacks

`onTranscriptData` carries Zoom's real-time speech-to-text, and `onChatData` carries chat messages. Both receive `(buffer, timestamp, metadata)`. The buffer becomes readable text through `toString('utf8')`, and `metadata.userName` names the person who spoke or sent the message.

## Media callbacks

`onAudioData` and `onShareData`, the latter for screen share, use the same three arguments. Video is the exception: `onVideoData` has a `trackId` in third position, ahead of `metadata`, and its buffer holds H.264 NAL units or JPG/PNG frames.

```javascript
client.onShareData((buffer, timestamp, metadata) => {
  console.log(`Screen share from ${metadata.userName}: ${buffer.length} bytes`);
});

client.onVideoData((buffer, timestamp, trackId, metadata) => {
  console.log(`Video from ${metadata.userName}: ${buffer.length} bytes`);
});
```

## Event callbacks

A third group reports what happens in the session instead of delivering content.

| Callback | Arguments | Reports |
|---|---|---|
| `onJoinConfirm` | `reason` | Join confirmation |
| `onParticipantEvent` | `event, timestamp, participants` | Participant events |
| `onActiveSpeakerEvent` | `timestamp, userId, userName` | A change of active speaker |
| `onSharingEvent` | `event, timestamp, userId, userName` | Screen sharing starting or stopping |
| `onLeave` | `reason` | The end of the session |

Screen sharing thus appears twice: `onShareData` delivers the shared content, while `onSharingEvent` signals when sharing begins and ends.